`api-request-route` entries were added to transcripts and session stores in version 0.3.337 of the Claude Agent SDK for TypeScript. Each one names the API provider that a conversation may have used. When a session is forked with `forkSession`, these entries are copied along with it.